**Reference passage: the `client.Files` service in the Anthropic Go SDK**

The Claude Files API holds files that message requests reference by ID. Go programs reach it through `client.Files`. Since the API has left beta, this service is called without a beta header, provided that the SDK is at version 1.65.0 or newer. Code written earlier may still send `files-api-2025-04-14`, the former beta header, and should be moved off it.

The service has five methods: `Upload`, `List`, `Delete`, `Download` and `GetMetadata`. `Upload` takes an `anthropic.FileUploadParams` struct and returns metadata describing the stored file.

Two fields of that metadata deserve attention. `ID` is the `file_id`, the value that later message requests use to name the file. `ExpiresAt` is the file's expiry time. For a file uploaded with no expiry it holds the zero value of `time.Time`.

An expiry is requested with `ExpiresInSeconds`, whose value is wrapped in `anthropic.Int`. In this example, `report` is a PDF opened with `os.Open`:

```go
temporary, err := client.Files.Upload(ctx, anthropic.FileUploadParams{
    File:             anthropic.File(report, "report.pdf", "application/pdf"),
    ExpiresInSeconds: anthropic.Int(86400),
})
if err != nil {
    log.Fatal(err)
}
fmt.Println(temporary.ID, temporary.ExpiresAt)
```

The value 86400 is one day. Expiry marks the point after which messages referencing the file fail. It is not a guaranteed-deletion control, so an application shouldn't treat `ExpiresAt` as proof that the file's data has been removed.